A property-management app in Go has Claude email tenants about maintenance visits. Three outcomes are possible: the mail goes out, the manager says no, or the mail server fails. The developer needs to know what her function should hand back in each case.

In the Anthropic Go SDK's beta tool runner (`BetaToolRunner`, package `toolrunner`), a tool's handler returns a content union and an error. Success is text in the union with a `nil` error:

```go
return anthropic.BetaToolResultBlockParamContentUnion{
    OfText: &anthropic.BetaTextBlockParam{Text: "sent to " + input.To},
}, nil
```

A denial and a failure share the other shape, an empty union plus the error:

```go
// manager declined
return anthropic.BetaToolResultBlockParamContentUnion{}, fmt.Errorf("denied by the user: %s", input.To)

// sending failed
return anthropic.BetaToolResultBlockParamContentUnion{}, err
```

In these snippets `input.To` is the recipient field of her input struct. The denial is returned before any sending code, and Claude receives it as a `tool_result` with `is_error: true`.